The calendar step of the `call-list` skill, part of Anthropic's Small Business plugin, offers to block 20 minutes on the owner's calendar for every lead on the list, on the target date. Proposed entries are shown first, in this form:

```
{time slot} — Call: {Contact Name} ({Company})
```

Claude is instructed to wait until the owner confirms which calls to block before it creates any calendar events.